Can some calls in a workspace be covered while other calls in the same workspace are left out? On Claude Platform on AWS, they can't. Partial coverage comes from dividing traffic between workspaces, for example sending a batch summarization job to one workspace and an internal chat tool to another. The reason is the way the beta feature Enterprise Frontier Safeguards (EFS) is scoped: switching it on for a workspace brings in every request to every model there.